The dcf-model skill in Anthropic's financial-services repository prescribes an order for laying out a Discounted Cash Flow workbook. All section row positions are defined before any formula is written. Headers and labels go in first, and section dividers and blank rows go in second. Only then are formulas written, using the row positions that have been locked, and each is tested immediately after it is created.